**What can Claude actually do for a marketing team?**

*I run marketing for a small company. Beyond writing blurbs, is Claude useful for a whole launch?*

Yes. A launch usually needs copy, graphics and a readout of the results, and Claude can help with all three once it has the right inputs. Give it your brand guidelines and approved wording, and it can draft copy and lay out designs in your brand. Connect your channel tools, and it can build the results readout. Typical outputs include launch graphics, a campaign brief, or a results deck, each made to your brand guidelines. The setup comes first: the on-brand work depends on Claude having your guidelines and approved lines, and the readout depends on the tool connections.